**Q: How do I know when `/claude-api build-eval` is finished? The script runs without errors, so is that the finish line?**

A script that runs is one of four pieces. The workflow has two sign-offs, points where it pauses for your approval: one on the inputs and one on the grading method. Once both are cleared, the eval is ready to hand over, and you should have all of these:

1. An input set that you have reviewed.
2. A grading method that you have validated.
3. A runnable script.
4. A baseline number, meaning the score your app gets today on the model you care about.

If you haven't yet looked through the cases, checked how they are graded, or seen a baseline score, the eval isn't at the handover point.